A reliability engineer browsing Anthropic's On-Call Kit on GitHub (`anthropics/oncall-kit`) opens an alert conversation about orphaned agents piling up and wonders whether it describes a real outage that she could cite in a team presentation.

It does not. The file, `test-fixtures/corpus/threads/INC-2048.md`, is an incident thread in the repository's test-fixture corpus, and its heading says so:

```
# INC-2048 — 2026-07-04 (FICTIONAL — test fixture)
```

Everything in it is made up. In the thread, alerts-bot reports `runner-orphans` firing at 15:22, and Dan Kovac blames "this morning's spot reclaim" and puts a reaping and teardown patch up for review. At 16:40 he writes "patch merged, orphan count dropping. fix looks good, monitoring 👀". The engineer can show it as a sample of an alert thread, but she should label it as fictional and not present it as a record of a real incident.